**Q: If we connect BILL to Claude, I assume it uses one shared account that can see everything and make changes. Is that right?**

No, on both counts. The Claude marketplace listing for BILL states that access is read-only, so Claude can search and summarize BILL data but can't change it. The integration also runs as each signed-in user, not through one shared account. The listing puts it as "same data, same access, same permissions as BILL itself." Each person asking Claude about payables, receivables or spend gets answers drawn from the data that their own BILL permissions already allow them to see.